While copying container images into a private registry for a ceramics marketplace, a developer lists three to fetch for the Claude connection: one for proxying, one for the client and one for initial setup. The third name cannot be found anywhere.

In release 3.0.0 of the Claude Enterprise MCP tunnel stack, published on December 15, 2026, setup had no image of its own. A single image, `tunnel-gateway` `v1.0.0`, was the proxy and also ran the setup component. Its digest, the `sha256:` identifier listed for the image, was:

```
sha256:c146ff0fe686494319ef97252d598165e0ae04f75ab0be15b1639bb4db176593
```

The list for 3.0.0 shrinks to two images: `tunnel-gateway` `v1.0.0` for both proxy and setup, and `tunnel-client` `v0.4.9` for the tunnel client. The developer should verify the release before deploying, a step that is the same on Helm and Docker Compose.